The operations lead of a small chain of veterinary clinics has his figures spread across Zoho Analytics. Some are in finished reports, some are on dashboards, and others are in tables fed by several connected data sources. Before linking an AI assistant, he wants to know whether it could reach only one of these kinds of material or all of them.

The Zoho Analytics Cloud listing in the Claude marketplace answers this in its description of the Zoho Analytics MCP connector, which lets AI assistants interact with business data and analytics using natural language. According to the listing, the connector "can access reports, dashboards, tables, and data across connected data sources." Each kind of material on his list appears in that sentence. The wording refers to connected data sources, so the listing's claim covers data in sources that are connected.